**`extraKnownMarketplaces` for an administrator-only marketplace**

The managed `extraKnownMarketplaces` setting in Claude Code can declare a plugin marketplace that lives in a directory on the machine, and this helps protect the hooks of a plugin that managed settings force-enable. Deploy the plugin's marketplace on each machine to a directory that only an administrator can write to, parent directories included. Declare that directory by absolute path in managed `extraKnownMarketplaces`. Inside the marketplace, list the plugin by relative path so that Claude Code runs the plugin from that directory.